**Starting an evaluation run from a JSON file**

Once the test cases for a Claude prompt evaluation are saved as JSON, a few lines of Python start the run. Read the file, convert its contents into a Python object, and hand that object to the function that processes every test case and gathers the results. In Claude Academy's course "Building with the Claude API", the file is `dataset.json`, the parsing call is `json.load(f)`, and the coordinating function is `run_eval`.

```python
import json

with open("dataset.json", "r") as f:
    dataset = json.load(f)

results = run_eval(dataset)
```